To tag events in a litigation timeline, Claude needs the case theory, pivot fact and key facts; to find the documents, it needs the storage sources and the default matter folder pattern. The first set lives in `matter.md` inside the matter's folder, and the second in the plugin's `CLAUDE.md`. The result goes back into that matter folder as `chronology.md`, unless a flag requests a format variant:

```
~/.claude/plugins/config/claude-for-legal/litigation-legal/matters/[slug]/chronology.md
```

These loading and writing steps are instructions in the `/chronology` skill of the litigation-legal plugin, published in Anthropic's anthropics/claude-for-legal repository.